Claude Sonnet 3.5 comprised the models `claude-3-5-sonnet-20240620` and `claude-3-5-sonnet-20241022`. Anthropic announced their deprecation on August 13, 2025 and set their retirement for October 28, 2025. The recommended model to migrate to was Claude Sonnet 4.5, with the model ID `claude-sonnet-4-5-20250929`, for improved performance and capabilities.